**Unpause Deployment with curl on the Claude API**

Unpause Deployment, a beta Managed Agents endpoint, is called on the Claude API at `api.anthropic.com` with a POST request that has no body. The curl command below sets `Content-Length: 0`, sends the version and beta headers, and passes the API key as a bearer token:

```bash
curl https://api.anthropic.com/v1/deployments/$DEPLOYMENT_ID/unpause \
    -X POST \
    -H 'Content-Length: 0' \
    -H 'anthropic-version: 2026-10-21' \
    -H 'anthropic-beta: managed-agents-2026-04-01' \
    -H "Authorization: Bearer $ANTHROPIC_API_KEY"
```

`$DEPLOYMENT_ID` stands for the identifier of the deployment to unpause.